A staff engineer turned on a special mode in Claude Code on Monday, opened a new session on Tuesday, and found it was no longer active. He also wants to switch it off partway through a session without restarting.

The mode is ultracode, and Claude Code's `/effort` command controls it per session. Either of these turns it on for the session:

```
/effort ultracode
/effort ultracode on
```

This turns it off:

```
/effort ultracode off
```

The command's reach is the session, which explains Tuesday. The `ultracode` settings key is the form that persists, so he uses that key when he wants the choice to last. The `on` and `off` arguments require Claude Code v2.1.284 or later.